**Q: I wrote a deduplicator for my Claude API agent's search results. Should I also sweep it over the whole conversation history for maximum savings?**

No. Limit it to repeats inside a single search result, such as one that prints a list per sub-query, and leave results from earlier turns exactly as they are. Rewriting history works against prompt caching, and on models that run the preserved-thinking check a client-side trim counts as an edit to the conversation.

Check whether the deduplicator is needed at all. If repeated passages make up a small share of your input tokens, skip the change. When you do apply it, show each passage once, tagged with its queries and with its citation label intact.